**Q: I see "local" and "remote" session endpoints in the Claude Compliance API. Which one has the Cowork sessions people begin in a browser on claude.ai?**

The remote ones. Cowork sessions started on claude.ai web or mobile run in the cloud, in Anthropic-managed environments, and so do Claude Tag sessions started in Slack. List them with `GET /v1/compliance/apps/sessions/remote`.

Claude Tag can also run on a self-hosted runner pool, and those sessions come back through the same remote endpoints even though the pool isn't Anthropic-managed. Cowork in Claude Desktop running on the user's machine is different: it belongs to the local family at `/v1/compliance/apps/sessions/local`.

Both families are read-only and limited to Claude Enterprise organizations, and coverage of some products is in beta.